Returning `DIRECT` for `github.com` alone is not enough to let Code sessions in Claude Desktop on 3P skip the proxy for it. That host, like other GitHub subdomains, is skipped only when the proxy auto-config (PAC) file answers `DIRECT` for it and also for the `api.`, `codeload.`, `uploads.` and `gist.github.com` hosts. Those four, along with plugin marketplaces, can each be skipped on the strength of their own `DIRECT` result. The PAC file in question is the one set in `egressProxyPacUrl`.